Thirty days feels like plenty to the founder of a trivia-night hosting app, who wants review files cleared from his AWS bucket quickly. His two-person team sometimes takes six weeks to finish a review.

In customer-owned storage on Amazon S3 for Enterprise Frontier Safeguards (beta), the lifetime comes from `ReviewExpiryDays` in the CloudFormation template, or `review_expiry_days` in the Terraform file. It is the only value in the setup file that he can set himself. It counts the days until Safety Case files and his team's responses expire, with a default of 2,555 (about 7 years) and a ceiling of 9,999.

A file expires whether or not its review is complete, so 30 days could take a file away mid-review. He asks his Anthropic account team before setting a number that low. A new number also applies to files already stored.